Andre clones a repository and runs `claude -p`, the non-interactive mode of Claude Code, in the new folder. The project's `.mcp.json` defines an MCP (Model Context Protocol) server whose request headers come from a helper, and he has never opened Claude Code there before.

The missing piece is folder trust. Claude Code 2.1.238 (August 20, 2026) changed MCP `headersHelper` in a project `.mcp.json` to require that the folder's trust dialog has been accepted. The same requirement was applied to inline MCP servers defined in project agent files and in agent files from `--add-dir` folders. Running under `claude -p` is no exception.

Andre has to accept the trust dialog for that folder first. For agent files brought in with `--add-dir`, the trust dialog that counts is the one for their folder.